**I'm writing a parser for the Compliance API feed and assumed the member invites toggle has an `enabled` boolean. I can't find one. What am I missing?**

There is no such field, because the direction of the change is in the activity type. `GET /v1/compliance/activities` returns `org_member_invites_disabled` when an admin turns member invites off for the organization, and `org_member_invites_enabled` when an admin turns them on. Both hold only the common fields: `type`, `actor`, `id`, `created_at`, `organization_id` and `organization_uuid`. Have your parser branch on the type. To see the history of the setting, request both types together:

```
GET /v1/compliance/activities?activity_types[]=org_member_invites_disabled&activity_types[]=org_member_invites_enabled
```